Before the completion badge in Claude Academy's "Claude with Google Cloud's Vertex AI" course, a learner passes through nine quizzes in the course outline. Eight of them sit at the ends of the topic modules, one per module, from API access through agents and workflows. The ninth, listed as taking 20 minutes, comes directly before the badge and is named the Final assessment quiz.